**I'm building a timeline of access changes for each plugin, keyed by plugin ID. What events feed it, and are there any traps?**

For Claude Enterprise plugins, the Compliance API Activity Feed splits access changes across different events:

- `plugin_installation_preference_updated` appears when an installation setting (who can use an organization-owned plugin) is set or removed.
- `role_assignment_granted` appears when a share is given in claude.ai.
- `role_assignment_revoked` appears when a share is withdrawn in claude.ai.

Your key is the first trap. `plugin_installation_preference_updated` identifies the plugin by `name` and `marketplace_id`, not by `id`, so match on that pair. The second trap is marketplace defaults: changing one records a single `marketplace_updated` event and nothing per plugin.